Amara, a tech lead, is drafting house rules for the developers who will maintain the company's Claude agents, and she wants them grounded in Anthropic's own recommendations.

The Agent SDK Development Plugin lists six best practices for Claude Agent SDK applications. Always use the latest SDK version, which the `/new-sdk-app` command checks for and installs. Run the verifier agent (`agent-sdk-verifier-py` or `agent-sdk-verifier-ts`) before deploying to production. Keep API keys secure by never committing `.env` files or hardcoding keys. Follow the SDK documentation, since the verifier agents check against official patterns. Create test cases for the agent's functionality. For TypeScript projects, type check regularly with:

```bash
npx tsc --noEmit
```

Five of these rules apply to Python and TypeScript alike, so Amara needs to mark only the type check as specific to TypeScript.